The code execution tool is one of the tools Anthropic provides for Claude, as opposed to a tool the developer defines. With it added, Claude can run Python on files that the developer uploads with the Files API. The Claude Academy course "Tool use with the Messages API" teaches how to add the code execution tool to an application in which basic tool use already works.